**A spinner that disappears too early**

In a photo-book app, a spinner appears when the Claude Managed Agents agent calls the layout tool, and it is hidden as soon as any further event arrives. After the team let the agent chat during layout, the spinner started vanishing while the layout was still running.

The team had turned on async tools, a beta feature on select models that lets the agent continue while tool calls run. In such a session, a call that runs emits the same types of events as in any other session, so the app has no new types to learn for it. The order is what changes. Events from the agent's other work, such as its reply to a customer, can come between a call and its result.

The spinner should therefore stay until that call's own result shows up, whatever arrives in between.